An incident-triage bot on Claude Opus 4.7 digs through server logs with tools. The team's wrapper counts tokens and kills the loop at a fixed total, which often leaves the on-call engineer with half an investigation and no summary. They want the model to know how much room remains.

Task budgets provide that. A task budget is a token allowance for a full agentic loop, covering thinking, tool calls, tool results and output. Claude Opus 4.7 sees a running countdown and uses it to prioritize its work and finish gracefully as the budget is consumed.

The feature launched in beta on Claude Opus 4.7 on April 16, 2026, and requests must include the `task-budgets-2026-03-13` beta header. The budget is advisory: it guides the model's pacing and is not a hard cutoff like the wrapper's kill switch.